Running bash output, @-mentioning files and turning on thinking with thinking keywords all became possible from within a user's own slash commands in one release of Claude Code. Anthropic's changelog for the terminal coding tool groups these three abilities in a single entry on custom slash commands, listed under version 1.0.30.